**Q: First day with Claude in Microsoft Foundry. How do I build the Ruby client, and what goes in `model`?**

Create an `Anthropic::FoundryClient` from the Anthropic Ruby SDK with your resource name and API key:

```ruby
anthropic = Anthropic::FoundryClient.new(
  resource: "example-resource",
  api_key: "my-foundry-api-key"
)

message = anthropic.messages.create(
  model: "claude-sonnet-5-6", # the name of your deployment
  max_tokens: 1024,
  messages: [{role: "user", content: "Hello, Claude"}]
)
```

Both constructor arguments have environment defaults. `resource` falls back to `ENV["ANTHROPIC_FOUNDRY_RESOURCE"]`, and `api_key` falls back to `ENV["ANTHROPIC_FOUNDRY_API_KEY"]`, so you can keep them out of the code. In `messages.create`, `model` is the name of your Foundry deployment, so replace the example value with whatever your deployment is called.